**Questions and answers about RAG with Claude**

*What does a RAG pipeline consist of?*
Retrieval-augmented generation (RAG) is a sequence of six steps. The source text is chunked, each chunk is turned into an embedding (a numerical representation of the text), and the embeddings are stored in a vector database. Then the user's query is embedded, the most similar stored embeddings are found, and a final prompt is assembled from the question and the retrieved chunk.

*Does all six-step work happen while the user waits?*
No. The first three steps (chunking, embedding the chunks, storing them) are preprocessing, completed before anyone asks anything. Only the last three, embedding the query, searching and prompt building, take place once a query has been submitted.

*At which step does Claude receive anything?*
Claude comes in at the final step, when the application builds one prompt holding both the user's question and the most relevant chunk.

*How is that prompt laid out?*
One workable layout opens with an instruction such as "Answer the user's question about the financial document." The question follows between `<user_question>` and `</user_question>`, and the retrieved text follows between `<report>` and `</report>`. For the question "How many bugs did engineers fix this year?", the `<report>` tags would hold a company report's Software Engineering section.

*What does the pipeline achieve?*
Because the retrieved chunk travels with the question, Claude can answer from your specific documents rather than just from its general training knowledge.